**Should I strip thinking blocks from Claude's turn and send each tool result as its own message?**

*That looked tidier to me while writing my tool loop with the Anthropic Java SDK.*

Do neither. On each pass of a hand-written loop over the beta Messages API, add Claude's response exactly as it arrived, thinking blocks included, using `addMessage(response)`. Follow it with a single user message that contains one `tool_result` for every `tool_use` block in that response. If Claude made three tool calls, the one message holds three results. Then call the API again:

```java
createParamsBuilder
    .addMessage(response)
    .addUserMessageOfContentBlockParams(toolResults);

response = client.beta().messages().create(createParamsBuilder.build());
```

In this snippet, `createParamsBuilder` is the beta `MessageCreateParams.Builder` that you keep reusing, `response` is the latest `BetaMessage`, and `toolResults` is a `List<BetaContentBlockParam>` holding the results.